Two combined caps shape the adjusted repair cost in the desk_agent eval's invented Acme Insurance manual. The $1,000 cap spans all aftermarket equipment lines together under EXCL-10 and disappears when a custom equipment schedule is in effect. The $500 cap spans supplement lines that arrived after the work was done without supervisor approval on file, applied once those lines are re-priced. A supplement asked for beforehand and approved is treated like any ordinary line, and an invoiced sublet line is paid at its billed amount. Step 9.4 of the manual, in Anthropic's claude-cookbooks, sets these rules.